Agent Skills reach Claude Platform developers through two APIs, and the setup differs between them. A Skill is a bundle of instructions, metadata and optional resources that Claude uses when relevant. With the Messages API, each Skill appears in `container.skills` with its `type` and `skill_id`, and the request includes the code execution tool, whose container runs the Skills. With Managed Agents, skills are attached in the agent's `skills` array or loaded from a GitHub repository mounted on the session.